**Q: Python MCP server. How do I send a status line to the client from inside a tool?**

Call `info()` on the context object and await it. In the Python SDK for the Model Context Protocol (MCP), tool functions are automatically given a `Context` argument, and its `context.info()` method sends a log message to the client while the tool is still running:

```python
await context.info("About to do research...")
```

The tool has to be an async function with a `context: Context` parameter for this line to work as written. You can call the method several times, for example once before a research step and again with `"Writing report..."` before the next step. Whether and how the user sees the message is decided by the client application, which handles it in a logging callback.